Sandboxed orchestration scripts, durable journaling, and budget enforcement are the three additions that a harness for real workloads would typically make to Claude's Python orchestration mode example, which is kept small on purpose. The first runs a model-written orchestration program in an isolated interpreter. The second swaps the local JSON file for a store that outlasts restarts and handles concurrent writers across machines. The third counts subagents over the entire session and refuses to go past a hard cap.